**Q: Porting our Terraform roles to Claude Platform on AWS. For environments, vaults and memory stores, do archive and delete share a single permission?**

They don't. Each of those three resources has one AWS IAM action for archiving and a different one for hard deletion, all under the `aws-external-anthropic` prefix:

| Resource | Archive action | Delete action |
| --- | --- | --- |
| `environments` | `ArchiveEnvironment` | `DeleteEnvironment` |
| `vaults` | `ArchiveVault` | `DeleteVault` |
| `memory_stores` | `ArchiveMemoryStore` | `DeleteMemoryStore` |

The routes differ as well. Archiving is `POST /v1/{resource}/{id}/archive`, while deletion is `DELETE /v1/{resource}/{id}`. For a vault, that means `POST /v1/vaults/{id}/archive` is authorized by `ArchiveVault` and `DELETE /v1/vaults/{id}` by `DeleteVault`. A role that should do both needs both actions.